**Skipping bundled scripts when a package already exists**

Sometimes the work an Agent Skill needs, such as formatting or linting, is already handled by a published package. In that case the skill does not have to bundle any code: its `SKILL.md` instructions name the package in a command, and an ecosystem tool resolves the dependencies when the command runs. Python users pick `uvx` or `pipx`, Node.js users pick `npx`, Bun environments have `bunx`, Deno has `deno run`, and Go has `go run`.

```bash
deno run npm:create-vite@6 my-app
go run golang.org/x/tools/cmd/goimports@v0.28.0 .
```